# The Official MCP Registry and the Terms That Govern It

The official MCP Registry is a service hosted at https://registry.modelcontextprotocol.io/. Its purpose is to be one central repository of Model Context Protocol (MCP) servers built by community members, so that AI applications can reach those servers easily. The Registry is currently in preview, which means that breaking changes or data resets may happen before general availability. Problems are reported at https://github.com/modelcontextprotocol/registry/issues.

Access and use are governed by the Official MCP Registry Terms of Service, which have an effective date of 2025-09-02 and fall under the laws of the State of California. Their scope includes submitting or publishing MCP servers, references to MCP servers, and data about servers or their developers. The Terms call this material "Registry Data."

A listing in the Registry is not a guarantee of anything. The service comes "as is" with no warranties of any kind, so accuracy, completeness, safety, durability and availability are not promised for the Registry itself, for the servers it includes, or for Registry Data. The operators also disclaim responsibility for any MCP server or Registry Data. They highly recommend that each user evaluate a server, and how well it suits the intended use case, before deciding whether to use it.

The Terms can change over time, for example when the law changes or when the Model Context Protocol changes. Notice of a modification is posted on the website or a successor location. A person who keeps accessing or using the Registry accepts the modified Terms by doing so, and a person who disagrees with them should stop using the Registry.